**Q: On WSL2, my git config is symlinked from a dotfiles folder. Since enabling Claude Code's read block with the sandbox, git sometimes ignores my settings. I thought git config was always let through?**

Not unconditionally. Under `permissions.blockReadsOutsideWorkingDirectories`, Claude Code re-opens global git configuration files to sandboxed commands, but it evaluates every file on its own, and two rules can explain what you see.

First, on Linux and WSL2 a configuration file that is a symlink can remain unreadable at its own path. `git` then proceeds without that file.

Second, if a file sits somewhere a sandboxed command can write, whether directly or by way of a symlink, Claude Code doesn't re-open the files it names, such as its `[include]` targets.